**I keep getting into long debates about whether AI coding tools are any good. How do I win over a Claude Code skeptic?**

Arguing the general case is rarely the most effective approach. The Claude Code champion kit treats skepticism as healthy, since engineers should be cautious about new tools, and advises a response in three steps. First, acknowledge the concern. Next, offer a brief reframe. Then propose one concrete demonstration of Claude Code on that person's own code. The demonstration carries most of the weight, because a single successful experience resolves most concerns.